Sofia is a QA engineer who wants to test her team's chat-removal code without destroying real conversations. She needs a realistic fake reply to feed into her unit tests.

The code under test calls the Claude API's Delete chat compliance endpoint, `DELETE /v1/compliance/apps/chats/{claude_chat_id}`, which permanently deletes a chat and all associated messages and files with no undo. A mocked reply suits that situation. A successful call returns status 200 with a body like this:

```json
{
  "claude_chat_id": "claude_chat_abc123",
  "id": "claude_chat_abc123",
  "type": "claude_chat_deleted"
}
```

Here `claude_chat_id` names the deleted chat, `id` is a deprecated field that always repeats the same value, and `type` is an optional constant string confirming deletion, defaulting to `claude_chat_deleted`. Sofia's assertions should check `claude_chat_id` rather than `id`, and a second fixture without `type` covers the case where that optional field is absent.